**`download_url` for Zoom recordings**

`download_url` is the link to a Zoom recording that appears in API responses and webhook payloads. The partner-built Zoom plugin's API Architecture guide states that these values are dynamically generated and require authentication. The recommended method is a Bearer access token in the Authorization header:

```bash
curl -L -H "Authorization: Bearer ACCESS_TOKEN" \
  "https://zoom.us/rec/archive/download/xyz"
```

A second method exists for webhook-triggered downloads: the `download_access_token` found in the webhook payload is sent as the Bearer token instead.